Which sendable event in Claude Managed Agents carries privileged system-level context? Five of the six candidates have other jobs, and all five are named with `user.` at the front. A message goes in `user.message`, an interruption in `user.interrupt`, an approval or denial in `user.tool_confirmation`, a custom tool's output in `user.custom_tool_result`, and the start of a rubric-graded loop in `user.define_outcome`. System-level context belongs to the sixth type, `system.message`.